**Making a single plugin mandatory or preinstalled**

Automatic installation in Claude Desktop on 3P can target one plugin instead of an entire marketplace. The meanings carry over unchanged: optional is `"available"`, preinstalled but removable is `"auto_install"`, and locked in place is `"required"`. The pin rule carries over too, so a marketplace that needs a fixed version for automatic installs needs it for these single plugins. From version 20.3155.0, these levels are set under `plugins` with `"by_plugin"`:

```json
"installationPreference": "by_plugin",
"plugins": { "deploy-guard": "required" }
```